A HIPAA-ready Claude API integration rests on a signed Business Associate Agreement (BAA) and a HIPAA-enabled organization. Once both exist, the organization can process protected health information (PHI) through supported API features while supporting its own HIPAA compliance. Eligible organizations can finish the setup directly in the Claude Console, where they review the BAA, execute it, and enable HIPAA readiness. The Console serves for this setup only: processing PHI through the Console interface is not covered.